`client.Beta.Organization.ExternalStorage.Activate` activates an organization's external storage entry. It is a beta method in the Anthropic Go SDK that sends POST /v1/organizations/external_storage/{external_storage_id}/activate. The arguments are a context, the `externalStorageID` string and a body of type `anthropic.BetaOrganizationExternalStorageActivateParams`. The method's results are an `*anthropic.BetaExternalStorage` and an `error`.

```go
client.Beta.Organization.ExternalStorage.Activate(ctx context.Context, externalStorageID string, body anthropic.BetaOrganizationExternalStorageActivateParams) (*anthropic.BetaExternalStorage, error)
```